# Annotated exchange: a charting tool returns a picture to Claude

The exchange below traces one round of client tool use on the Claude API. A client tool runs in the developer's code, and here it is a hypothetical `plot_sales` tool that draws a chart.

**The response.** The example uses `claude-opus-5-6`:

```json
{
  "id": "msg_01Aq9w938a90dw8q",
  "model": "claude-opus-5-6",
  "stop_reason": "tool_use",
  "role": "assistant",
  "content": [
    { "type": "text", "text": "I'll plot that region's sales." },
    { "type": "tool_use", "id": "toolu_01", "name": "plot_sales", "input": { "region": "West" } }
  ]
}
```

A `stop_reason` of `tool_use` signals work for the application. The block's `name` picks the function, `input` supplies arguments that conform to the tool's `input_schema`, and `id` is the unique value to save for matching the result.

**The follow-up request.** After running `plot_sales`, the application keeps all earlier messages and appends the response's `content` as an `assistant` message without edits, so the text block stays too. A `user` message follows:

```json
{
  "role": "user",
  "content": [
    {
      "type": "tool_result",
      "tool_use_id": "toolu_01",
      "content": [
        { "type": "text", "text": "West region sales chart" },
        {
          "type": "image",
          "source": { "type": "base64", "media_type": "image/jpeg", "data": "/9j/4AAQSkZJRg..." }
        }
      ]
    }
  ]
}
```

The `tool_use_id` copies the saved `id`. The chart travels as a base64 `image` block beside a `text` caption, and a `document` block could sit in the same list. Both `content` and `is_error` are optional. This run succeeded, so `is_error` is absent; it would be `true` after a tool failure or an invalid call.

The request goes out with the same `tools` as the first one. Should the next `stop_reason` be `tool_use` again, the application performs another round in the same way.